# Troubleshooting 400 and 404 errors when compacting Claude message threads

These entries cover message threads, the append-only conversations continued by response `id`, combined with threshold compaction, the beta feature that summarizes a conversation at a token trigger. The combination is available on the Claude API, Claude Platform on AWS, and Claude in Microsoft Foundry.

**A 400 error comes back when the edit is sent.** Check the shape of the `compact_20260112` edit. On a thread it must have `pause_after_compaction` set to `true`, and it must not include `instructions`. A `trigger` is permitted. Also confirm the setup: the edit and both beta headers, `message-threads-2026-08-12` and `compact-2026-01-12`, belong on every request from the create request onward, unchanged, and that includes the `trigger` value.

**A 404 error follows a response with `stop_reason` `"compaction"`.** The continue request pointed at an `id` the API never stored. On reaching the trigger, the API writes its summary, returns a `compaction` block (perhaps beside server tool blocks) and stops, keeping neither that response nor the messages of the request.

**The code tries to append the compaction response to the old thread.** That cannot work, since the response is unstored and a thread's earlier turns cannot be replaced. Start a new thread from the summary, after checking that the block's `content` is not `null`, which signals that no summary was written.

**A 404 error occurs later, on the new thread.** Continue requests should start from the new thread's first response `id`. To recover, replay your own copy of the conversation beginning with the `assistant` message that holds the `compaction` block, because that message is now the start of the history.